`web_fetch_20260209` and later versions of Claude's web fetch tool are not eligible for Legacy ZDR or EFS ZDR by default, because they use dynamic filtering, in which Claude runs code to filter fetched content. Setting `"allowed_callers": ["direct"]` on the tool turns dynamic filtering off. Web fetch as a feature is available on every model and is eligible for zero data retention (ZDR), with restrictions for Covered Models. Website publishers might still retain request data, such as fetched URLs, under their own policies.

```json
{
  "type": "web_fetch_20260318",
  "name": "web_fetch",
  "allowed_callers": ["direct"]
}
```